Async tools, the Claude Platform feature for letting a slow tool keep working in the background, are not available through the tool runner in the Claude SDKs. To use them, a developer calls the Messages API from a loop of their own, with a model that supports the feature. Such a loop starts slow tools in the background and responds when Claude calls the wait tool. It also delivers late results, which arrive after a call was first reported as running, and it ends each call that it stops.